**Q: Couldn't the LLM step in the Claude for Healthcare fraud-detection skill inflate the numbers? I assumed it could add findings or raise the dollar amounts.**

No, the design rules that out. The Adjudicate stage, where an LLM judges gray-area findings one at a time, may dismiss or downgrade a finding. It may never add a finding or change a dollar amount.

A dollar audit backs this up: exposure after adjudication must always be less than or equal to the tier-1 floor. The skill's README writes the check as:

```
$-audit: post-adjudication exposure ≤ tier-1 floor, always
```

Each run also saves `referrals.json` and `adjudicated.json` as stage snapshots, part of the run's audit trail.